**Q: My MCP SEP is Standards Track, but it's a security recommendation about hardening implementations. Nothing changes on the wire. Am I stuck writing a conformance scenario anyway?**

No. Being Standards Track doesn't trigger the requirement on its own. SEP-2484 (created 2026-03-27) exempts Model Context Protocol Standards Track proposals that have no observable protocol behavior, and it gives three examples: clarifications of existing behavior that touch only documentation, schema annotations that leave validation and runtime behavior unchanged, and security recommendations about implementation hardening as opposed to wire-level requirements. Yours matches the third. The exemption depends on nothing being observable, so if the proposal also changes messages, HTTP status codes, headers or similar peer-detectable behavior, it is in scope and needs a scenario before `Final`.